Gulsen Greenberg starts cloud sessions of Claude Code with several plugins synced from claude.ai. The first reply in each new conversation used to be slow, because it sat waiting for those plugins' local helper servers to come up.

Claude Code 2.1.304 improved this. In cloud sessions, a new conversation's first turn no longer waits for the local (stdio) MCP servers of plugins synced from claude.ai. There is one exception, for a server that sets:

```
alwaysLoad: true
```

The first turn still waits for such a server. If one of Gulsen's servers has to be ready before Claude answers the opening message, that setting keeps the wait for it, while her other synced plugins' stdio servers no longer hold up the first turn.